"Claude on Google Cloud" is a Claude Academy course about working with Claude through Vertex AI, which belongs to Google Cloud. The model used in the course is Claude Haiku 4.5. That choice carries over to assessment: the course's "Quiz on features of Claude" tells learners to give their answers as they apply to Claude Haiku 4.5, the course's model, rather than to some other Claude model.